Anthropic's guide "Define success criteria and build evaluations" supports the groundwork that comes ahead of prompt engineering for Claude. It offers tips and guidance to developers who have not yet set up what prompt engineering assumes: clear success criteria for the use case, empirical ways of testing against those criteria, and a first draft prompt. Anyone missing one of these should spend time establishing it first and turn to improving the prompt afterward.